Claude for M365, the set of Claude-powered add-ins for Excel, PowerPoint, Word, and Outlook, can be used with third-party platforms. This is a deployment option that falls under enterprise admin setup. There are four ways to connect: through Amazon Bedrock, through Google Cloud Vertex AI, through Microsoft Foundry, or through an LLM gateway (LLM stands for large language model).